**The `tenant` claim and its link to `iss`**

`tenant` is a claim that Anthropic sets in a workload authorization grant, the JWT that identifies a Claude Managed Agents agent (beta, available by request). Its value is the ID at the end of `iss`. Anthropic also sets `iss`, which is the issuer URL of the customer, meaning the organization that runs the agents. That trailing ID is opaque.

```json
{
  "iss": "https://identity.anthropic.com/issuers/iss_abcdefghijklmnopqrstuv",
  "tenant": "iss_abcdefghijklmnopqrstuv"
}
```